An engineering manager at a logistics company followed a walkthrough for measuring whether her team's AI coding assistant pays for itself. A week later one developer's numbers are missing, another keeps being asked to log in, and she wants one place to look up fixes.

That place is `troubleshooting.md` in Anthropic's GitHub repository anthropics/claude-code-monitoring-guide. The file is titled "Claude Code Troubleshooting Guide" and offers quick solutions for common Claude Code issues related to telemetry and ROI (return on investment) measurement. It sits in the same repository as the guide to setting up telemetry, measuring costs and tracking productivity.

Its problems are grouped under five headings: telemetry, installation, authentication, performance and metric collection. Most entries state a problem and then list solutions, often as shell commands. She would look under telemetry or metric collection for the missing numbers and under authentication for the login prompts.